**Pre-merge checklist for a new tool class (Anthropic Java SDK)**

Run through these items before registering a class with `addTool()` on the beta `MessageCreateParams` builder. The sample below is used throughout.

```java
enum StorageTier { STANDARD, ARCHIVE }

@JsonTypeName("s3_upload")
@JsonClassDescription("Upload a report to a storage bucket")
static class S3Upload {
    @JsonPropertyDescription("The destination bucket")
    public String bucket;

    @JsonPropertyDescription("The storage tier to use")
    public StorageTier tier;
}
```

**Descriptions are present.** `@JsonClassDescription` tells Claude what the tool does, and `@JsonPropertyDescription` on each public field explains one parameter. Both come from `com.fasterxml.jackson.annotation`. An enum such as `StorageTier` is a valid field type.

**The class can be instantiated.** It is top-level or a `static` nested class.

**The name is the one you expect.** The SDK inserts an underscore before a capital in only two positions: following a lowercase letter (`ParseJSON` gives `parse_json`), or between a capital and a lowercase letter (`MyJSONParser` gives `my_json_parser`). A capital after a digit gets none, so this class would have been called `s3upload`. The `@JsonTypeName` annotation overrides that, and the SDK uses `s3_upload` verbatim.

**The schema passes the local check.** Unless told otherwise, `addTool()` validates the JSON schema derived from the class and raises `IllegalArgumentException` on anything it disallows. A `Map` field and `minimum` are both in that group.

**Any opt-out is deliberate.** The local rules resemble the Claude API's supported JSON Schema subset without matching it; `pattern` and `default` are rejected locally, for instance. To hand one tool's check to the API, write `.addTool(S3Upload.class, JsonSchemaLocalValidation.NO)`, importing the type from `com.anthropic.core`.